# Will it pass? Sorting Messages API requests under the late-May 2025 rules

Each case below describes a request to the Claude Messages API and gives the outcome under rules released between February and May 2025.

**Case 1: a history with `tool_use` and `tool_result` blocks and no `tools`.** Allowed. The February 27, 2025 update dropped the requirement to provide `tools` alongside those blocks.

**Case 2: `tool_choice` set to the `none` option.** Allowed. That option, added on the same date, prevented Claude from calling any tools.

**Case 3: cache control on the first of three blocks in `tool_result.content`.** Rejected with a validation error. From May 1, 2025, cache control (the prompt caching marker) belonged in the parent `content` block of `tool_result` and `document.source`.

**Case 4: cache control on the last block in `document.source.content`.** Allowed. For backward compatibility the API applied it to the parent block instead, and it did the same for the last block of `tool_result.content`.

**Case 5: extended thinking enabled, with this nucleus sampling value.**

```json
"top_p": 0.97
```

Allowed. The May 22, 2025 release let `top_p` be set between 0.95 and 1 when extended thinking, the step-by-step thinking mode, was on. A value of 0.8 lay outside the permitted range.

**Case 6: no `top_p` in the request.** Allowed, and the default of 0.99 applied. That default replaced 0.999 for all models on May 22, 2025, to increase answer quality and decrease tool errors. Setting `top_p` to 0.999 reverted the change.